Account administration, provisioning and team-wide system management fall outside the stated focus of the RingCentral plugin on the Claude marketplace. What it targets instead is one person's communication workflow, for an individual who wants to keep up with daily communications more quickly. The plugin that draws this line between personal use and administrative work is RingCentral Phone.